System packages install first and Python packages last when a Claude Managed Agents (beta) cloud sandbox is prepared, because package managers run alphabetically. The sequence starts with apt-get packages such as `"graphviz"` under `apt`. Rust follows under `cargo` (`"hyperfine@1.18.0"`), then Ruby under `gem` (`"rails:7.1.0"`), Go modules under `go` (`"golang.org/x/tools/cmd/goimports@latest"`), Node.js under `npm` (`"express@4.18.0"`), and Python under `pip` (`"sqlalchemy==2.0.30"`). Several of these strings pin a specific version. All six keys belong to the environment's `packages` field.